An admin who wants the exact permissions before approving Claude Tag's Claude app in Slack should read the list displayed at install time, because the requested set may differ from one release to another. Broadly, the app asks for bot scopes that let it read and post where it is a channel member, work with reactions, files and canvases, look up users and search public channels. The authoritative, current list is on Slack's install consent screen.